**Explaining why a connector share ended**

Amara writes a chat bot that tells teammates why a Claude artifact stopped using someone's connector (MCP server). She reads `reason` on `claude_artifact_connector_share_revoked` activities from the Compliance API (`GET /v1/compliance/activities`):

- `withdrawn`: someone who could edit the artifact, or the sharing member, withdrew it.
- `replaced`: a newer share of a same-named connector on this artifact took its place, from another member or from the same member after reconnecting the connector.
- `sharer_lost_edit_access`: the sharer can still view but no longer edit. It is recorded when the artifact is next opened, which can be later than the change.

`unspecified` is never emitted. Values may be added over time, so her Python code treats unknown ones as `withdrawn`:

```python
known = {"withdrawn", "replaced", "sharer_lost_edit_access"}
reason = activity["reason"] if activity["reason"] in known else "withdrawn"
```